**Q: I've been building with the Claude API for a while and would like to pitch a new notebook for Claude Cookbooks. What sort of thing do the maintainers actually want?**

Proposals for new cookbooks that demonstrate Claude's capabilities are welcome, according to the issue guidelines in the anthropics/claude-cookbooks repository (`.github/ISSUE_GUIDELINES.md`). The guidelines list four qualities the maintainers are looking for:

- notebooks that showcase Claude API/SDK capabilities directly
- practical, real-world use cases
- clear educational value with problem-focused learning
- self-contained examples that users can run immediately

An idea matches that list when it uses the Claude API or SDK itself, teaches through a practical problem, and comes as a self-contained example that a reader can run right away.